# The Opening Line of a Prompt to Claude

A prompt is the text a developer sends to Claude to request some piece of work. Anthropic's "Building with the Claude API" course on Claude Academy singles out one part of it above the rest: the first line. That line sets the stage for everything written after it, and the course teaches that getting it right can improve results dramatically.

Two principles govern a good first line, clarity and directness. Together they call for simple wording that leaves no ambiguity about what Claude is being asked to do. The two are related, but they address different things.

**Clarity** concerns the wording and content of the request. A clear opening has three properties:

- Its language is simple enough that anyone could understand it.
- It states exactly what is wanted, without beating around the bush.
- It puts a straightforward statement of Claude's task at the very start.

**Directness** concerns how the request is structured. A direct opening is phrased as an instruction rather than as a question, and it begins with an action verb. "Write," "Create," and "Generate" are the course's examples of such verbs.

A first line can satisfy one principle and miss the other. A short question in plain words may be easy to read, yet it is still a question, so it is not direct. A sentence that starts with "Write" but then wanders through vague description has the right structure and still lacks clarity. When drafting a prompt for the Claude API, check the first line against each principle separately: confirm that it names the task plainly, and confirm that it is a command led by a verb.